**Interview question: one Skill, four departments**

*Prompt.* "You are building an Agent Skill that helps Claude analyze BigQuery data for finance, sales, product and marketing. How do you arrange the files?"

*A strong answer begins with separation by domain.* Each domain gets a file of its own, and `SKILL.md`, the Skill's main file, provides the overview and navigation. A question about sales metrics then requires only the sales schemas, with finance and marketing data left unread. Token usage stays low and the context stays focused.

*It gives a concrete map.* Anthropic's BigQuery Data Analysis example uses this one:

| Topics | File |
|---|---|
| Revenue, ARR, billing | `reference/finance.md` |
| Opportunities, pipeline, accounts | `reference/sales.md` |
| API usage, features, adoption | `reference/product.md` |
| Campaigns, attribution, email | `reference/marketing.md` |

The same example offers quick searches for specific metrics:

```bash
grep -i "revenue" reference/finance.md
grep -i "pipeline" reference/sales.md
grep -i "api usage" reference/product.md
```

*Follow-up: "The sales file is getting large. Can it link onward to its own sub-files?"* A good candidate spots the risk. With nested references, Claude might preview a file using a command like `head -100` instead of reading it through, which leaves its information incomplete. Any new file should be linked directly from `SKILL.md`, one level deep. A file inside the `reference/` folder meets that rule as long as `SKILL.md` holds the link.

*Follow-up: "What if the file stays whole?"* Once a reference file is longer than 100 lines, it needs a table of contents at the top. Even a partial read then shows Claude the full scope of the file, and Claude can go on to read everything or move straight to the relevant section.